**Q: Am I reading this right? The Zoom Phone endpoints for an account's inbound blocked statistics use scopes with "extension" in the name?**

You are. The granular OAuth scopes reference in the partner-built Zoom plugin (anthropics/knowledge-work-plugins) names these endpoints for the account and their scopes for extensions. "List an account's inbound blocked statistics" needs `phone:read:list_extension_inbound_block_rules_stat`. "Delete an account's inbound blocked statistics" needs `phone:delete:extension_inbound_block_rule_stat`. Each is listed as `:admin` or `:master`, for example `phone:read:list_extension_inbound_block_rules_stat:admin`. Watch the spelling when copying them: the list scope has the plural `rules_stat`, while the delete scope has the singular `rule_stat`.